An `import` block brings an existing resource under the Anthropic Terraform provider. It names the target address in `to` and the import ID in `id`. Each resource's reference page on the Terraform Registry shows its import ID.

```hcl
import {
  to = anthropic_workspace.research
  id = "wrkspc_01AbCdEf23GhIj"
}
```

Generate the matching resource block next:

```bash
terraform plan -generate-config-out=generated.tf
```

Some values are missing from the output, so add them in `generated.tf`. Check the result with `terraform plan`, and complete the import with `terraform apply`.